No Bundle mentions a host, no credential fits, and Claude Tag sends a request there anyway. What happens in an Anthropic-hosted environment? If some allow entry restricts that host to particular methods or paths, Agent Proxy refuses the request outright (a `*` entry or a port-only restriction is not counted). For every other host, absence of a rule is not permission: passage depends on whether the environment's network access setting allows the request. Allow and block entries themselves are edited through the Claude Tag API, a beta open only to Claude Enterprise organizations.